Verified status affects which components an organization can include in a plugin submitted to Anthropic's directory, the catalog that users browse on claude.ai and in Cowork. When the organization isn't Verified, the directory refuses a plugin that contains certain components, such as a hook or a local MCP server. The author then has two choices: remove those components before submitting, or publish the Claude Code plugin through their own marketplace, a `.claude-plugin/marketplace.json` file in a git repository.